Night-shift technicians at a wind farm consult a troubleshooting assistant roughly every twenty or thirty minutes. To keep replies quick, the developer runs a timer that pings Claude all night with no-reply requests, and most pings serve nobody.

Those pings are pre-warm requests (`max_tokens: 0`) that keep the Claude API prompt cache alive. The default entry has a 5-minute TTL, or lifetime, so it needs a new pre-warm at least every 5 minutes. When gaps between user requests run longer, the recommended choice is the 1-hour cache duration, selected with `"ttl": "1h"` in the block's `cache_control`. It suits prompts used less often than every 5 minutes but more often than hourly, and both durations behave the same for latency.

One-hour writes show up in `usage.cache_creation.ephemeral_1h_input_tokens`. A prompt sent more often than every 5 minutes should stay on the 5-minute cache, which keeps refreshing at no additional charge.